Workflow runs in Claude Managed Agents expose states and events that a client application can follow. A run is created through dynamic workflows, a beta feature: an agent takes on a large task by writing a script that starts many agents and combines their results, and a self-hosted server executes that script in the background. An agent with workflows can begin a run without being asked, and your client can follow that run's states and events as well.